A media engineer is building a tool that captures unprocessed data directly from video meetings. His attempt to start capturing fails with a permissions error, and a teammate says something similar worked on another operating system.

The teammate's experience may not carry over, because raw data availability in the Zoom Meeting SDK varies by platform. The Zoom plugin in Anthropic's knowledge-work-plugins repository says, in its reference "Forum-Derived Top Questions (Meeting SDK)", to always ask for the platform and SDK variant, and whether supported raw-data APIs for that platform are being used. When starting raw recording fails on permissions, two checks follow: confirm the required entitlements or features, then confirm the app permissions and OS permissions. The engineer should establish his platform and SDK variant first, then work through both permission checks.